Two rows in a Claude Enterprise cost report can refer to the same claude.ai project, each with a different project ID. Reading only one of them would miss the amount in the other. In Usage and Cost Analytics API reports grouped by project, a beta option for organizations with access to project tags, this can happen when the project was upgraded to the new projects experience.